**Troubleshooting: a Claude Code permission rule has no effect**

**Symptom: a rule copied from the transcript, such as `Stop Task`, never matches.**
The transcript and the permission dialog show a label, which can differ from the tool's canonical name. Permission rules and hook matchers don't match the label. Replace `Stop Task` with `TaskStop`. For deny and ask rules, Claude Code reports the problem in a startup warning.

**Symptom: the startup warning says a `Read(*)` rule `adds nothing to Read's default`.**
You can delete that rule from your settings file.

**Symptom: a startup warning appears for `Bash(command:rm *)`, and the rule is ignored.**
Parameter rules, written `Tool(param:value)`, can't match a tool's primary content field: `command` (Bash, PowerShell), `file_path` (Read, Edit, Write), `path` (Grep, Glob), `notebook_path` (NotebookEdit), or `url` (WebFetch). A compound command could slip past that Bash rule, which is why Claude Code disregards it. Switch to the tool's own specifier, as in `Bash(rm *)`, `Read(./path)`, or `WebFetch(domain:host)`.

**Symptom: `Agent(model:*)` misses some Agent calls.**
A parameter left out of the call is never matched, so a call with `model` unset passes the rule by. On most tools `*` stands for any sequence of characters in a value that is present, which is why `Agent(isolation:*)` catches any explicit isolation value.

**Symptom: a parameter rule with part of a value doesn't match.**
Without `*`, the rule has to match the parameter's whole value. Spaces around the colon aren't the cause, because Claude Code ignores them.